A question sent to Claude can carry more than the user's words. When the answer may depend on outside data, the developer's server adds instructions on how extra data can be obtained, so that Claude can go on to ask for what it needs. A weather app on Claude with Amazon Bedrock, for example, sends the user's question together with details on retrieving current weather. This opening message from server to Claude is the initial request, step one of tool use, followed by the tool request, data retrieval and final response.